**Asking about email in an ordinary conversation**

A communications specialist only ever types questions to Claude Desktop in a regular conversation. He wants Claude to pull last week's press inquiries from Outlook, and before trying he files a ticket asking IT to switch on extra features he believes are needed.

The ticket is unnecessary. The Microsoft 365 connector in Claude for Government works in Chat once the member has signed in. Cowork is not a prerequisite, and neither is Advanced file analysis.

What he does need is the connector set up by an administrator and his own sign-in. In Claude Desktop he opens **Plugins > Connectors** (**Customize > Connectors** on earlier versions), selects **Connect** on **Microsoft 365**, and signs in with his Microsoft work account. He can then ask in Chat for the press inquiries. Claude reaches only content that he can already open in Microsoft 365.